Running a second team on Claude Team plans

Tobias owns a catering business and recently opened a separate event-planning company. The caterers already share a Claude Team plan, and he wants the planners to have a group of their own. He has been searching the existing organization's settings for a way to split it in two.

Having more than one team is possible on Claude Team plans, and the way to get there is to purchase more than one Team plan. For Tobias, that means keeping the catering plan as it is and buying a second Team plan for the event-planning staff. He goes directly to Anthropic's team creation page and begins by naming the new team.

This route applies to Team plans. A company that wants several Enterprise plans can reach out to Anthropic's Sales team instead.